Marta produces a language-tutoring podcast, and a developer has handed her a file called `audio.pcm` recorded from a live lesson. She has a playback command that works but wants to know what each option means before she changes anything.

The raw audio capture guide for the Zoom Video SDK on Windows, part of the Zoom plugin in Anthropic's knowledge-work-plugins repository, explains the three flags used with FFmpeg and FFplay. `-f s16le` declares signed 16-bit little-endian PCM, which is uncompressed audio. `-ar 32000` sets the sample rate to 32000 Hz. `-ac 1` means mono, and `-ac 2` replaces it for stereo. These values match the audio format that the guide lists for the SDK.

```cmd
ffplay -f s16le -ar 32000 -ac 1 audio.pcm
ffmpeg -f s16le -ar 32000 -ac 1 -i audio.pcm output.wav
```

The first command plays the file, and the second converts it to WAV.